Lena is sketching a system in which several AI agents handle insurance claims, and she is stuck on two questions: who is in charge of whom, and how do the agents pass information to each other?

Anthropic's guide "Building Effective AI Agents" outlines options for both. In a multi-agent architecture, agents with specialized capabilities work toward common goals. The structure might use orchestrators, coordinating agents that delegate to specialists, or a hierarchy in which senior agents manage subagents. For communication, agents can talk directly to one another or coordinate through shared memory and message queues.

The guide adds that Agent Skills, modular packages of specialized knowledge, workflows and tool integrations, can be strategically distributed across the agents to create deep specialization. Lena could give each claims agent the skills that match its role.